`client.messages.stream`, `stream.text` and `stream.accumulated_message` together form a full streaming routine for the Claude API in the Anthropic Ruby SDK. The first opens the stream, the second supplies text to print, and the third waits for the end and returns the message, whose `usage.output_tokens` is the final output token count. Keep the `stream.text` loop ahead of `accumulated_message`, because `stream.text` yields nothing on a stream that has been consumed.

```ruby
stream = client.messages.stream(
  model: :"claude-opus-5-6",
  max_tokens: 64000,
  messages: [{ role: "user", content: "Write a haiku" }]
)

stream.text.each { |text| print(text) }

message = stream.accumulated_message
puts message.usage.output_tokens
```